**`kubectl get crd sandboxclaims.agents.x-k8s.io` isn't the right name, apparently. What are the full CRD names to check before a GKE sandbox migration for self-hosted Claude Managed Agents?**

Only `sandboxes` sits directly under `agents.x-k8s.io`. The other three custom resource definitions (CRDs) end in `.extensions.agents.x-k8s.io`. The cluster-side check prints `.status.storedVersions` for all four:

```bash
kubectl get crd sandboxes.agents.x-k8s.io -o jsonpath='{.status.storedVersions}'
kubectl get crd sandboxclaims.extensions.agents.x-k8s.io -o jsonpath='{.status.storedVersions}'
kubectl get crd sandboxtemplates.extensions.agents.x-k8s.io -o jsonpath='{.status.storedVersions}'
kubectl get crd sandboxwarmpools.extensions.agents.x-k8s.io -o jsonpath='{.status.storedVersions}'
```

If the output includes `v1alpha1`, you need to migrate, because GKE's automatic upgrades replace that Agent Sandbox API with `v1beta1`. A clean result covers the cluster only. Also read the API version of the `SandboxTemplate` object in each environment's Helm manifest, since `v1alpha1` there requires the migration too.